The Claude Code Action solutions guide (`docs/solutions.md` in anthropics/claude-code-action) lists eight scenarios in its table of contents, where PR stands for pull request:

1. Automatic PR Code Review
2. Review Only Specific File Paths
3. Review PRs from External Contributors
4. Custom PR Review Checklist
5. Scheduled Repository Maintenance
6. Issue Auto-Triage and Labeling
7. Documentation Sync on API Changes
8. Security-Focused PR Reviews